**Undoing a bad prompt quickly**

It is late afternoon, and Amara, the on-call engineer at an online retailer, sees refund questions landing in the wrong queue since this morning's change to the assistant's instructions. She expects to revert a commit and wait for a release.

Because the assistant runs on Claude Managed Agents, the rollback needs no deploy. Every prompt update creates a new immutable version under the same agent ID, and the earlier version remains on the server. Callers point `sessions.create` back at the older number, as in this Python SDK call:

```python
session = client.beta.sessions.create(
    agent={"type": "agent", "id": AGENT_ID, "version": 1},
    environment_id=ENV_ID,
)
```

`ENV_ID` identifies the Environment, the container template that the agent runs in. Version 2 also stays on the server, so the team can keep iterating on it while production runs version 1. A caller that passes only the plain agent ID still gets the latest version.